**Resumable Messages: the first request after the turn ends (Python SDK)**

Resumable Messages (Claude API beta) keep all blocks of a turn in one `assistant` message. When the turn finishes, for example at `end_turn`, the final response's `content` joins that message, and the next `user` message is sent without a resumption token. In the rare `schema_enforcement_failed` case, discard the response and don't append it. Below, `blocks` holds the turn's earlier complete blocks and `final` is the last response:

```python
blocks.extend(final.content)
messages = [
    {"role": "user", "content": "Write a 20,000-word guide to SQL indexes."},
    {"role": "assistant", "content": blocks},
    {"role": "user", "content": "Now list the five main points."},
]

with client.beta.messages.stream(
    model="claude-opus-5-6",
    max_tokens=32768,
    messages=messages,
    resumption={"type": "enabled"},  # no token
    betas=["resumption-2026-10-08"],
) as stream:
    response = stream.get_final_message()
```